**Checking that this week's menu rules went out**

A catering company's quoting agents follow a folder of menu and portion rules that changes every Monday. The developer keeps a spreadsheet of edits and wonders whether each agent needs updating afterwards.

When the folder is an `anthropic_skill`, the Anthropic Terraform provider resource that publishes files as a skill, versioning is automatic. Any apply that changes one of its files publishes a new version. The `latest_version_id` attribute shows the newest, so it can be surfaced after each apply:

```hcl
output "menu_rules_version" {
  value = anthropic_skill.menu_rules.latest_version_id
}
```

An agent whose `skills` argument lists the skill with no `version` uses the latest version, so the quoting agents need no edit. One file change behaves differently: altering the `name` in `SKILL.md` replaces the skill and deletes all of its versions.